Omar, a data analyst at a solar installer, is designing a table to hold the revision history of the company's quoting agent, a Claude Managed Agents agent on Amazon Bedrock. He needs to know which columns to plan for.

The example 200 response of the beta List Agent Versions endpoint for Amazon Bedrock shows nine fields on an item in the `data` array:

```json
{
  "id": "agent_011CZkYpogX7uDKUyvBTophP",
  "archived_at": null,
  "created_at": "2026-03-15T10:00:00Z",
  "model": {
    "id": "us.anthropic.claude-sonnet-5-5"
  },
  "name": "My First Agent",
  "resource_arn": null,
  "type": "agent",
  "updated_at": "2026-03-15T10:00:00Z",
  "version": 1
}
```

Omar plans columns for `id`, `archived_at`, `created_at`, `model`, `name`, `resource_arn`, `type`, `updated_at` and `version`. In this example, `type` is the string `"agent"` and `version` is a number, so he makes the version column numeric.